The earnings-analysis skill, part of the earnings-reviewer agent plugin in Anthropic's financial-services GitHub repository, divides its earnings update workflow into timed phases. Phase 2, Analysis, is allotted 2-3 hours and runs from Step 5 through Step 11: beat/miss analysis, segment/geographic/product analysis, margin analysis, guidance analysis, updating the financial model, updating valuation and price target, and assessing rating impact. Phase 3, Chart Generation, follows with a single step, Step 12, and an allotment of 1-2 hours.